Moving a Claude integration from the Claude API to another platform does not require renaming its betas, because every platform that accepts a beta knows it by an identical name. Two things need checking: whether the target platform accepts that beta at all, since some do not accept every one, and how the name travels. On Microsoft Foundry, Google Cloud, Claude Platform on AWS and the `bedrock-mantle` endpoints of Claude in Amazon Bedrock, it travels just as on the Claude API, in the `anthropic-beta` header.